Content withheld under Anthropic model policy leaves a marker in a Claude Managed Agents (beta) agent event. A client that renders the event's message content should expect a placeholder block whose only field is `type`. Such blocks originate from the platform alone, and the API answers with a 400 error when a user event carries one. The type value to check for is `redacted`:

```json
{"type": "redacted"}
```